The Customer.io connector covers setup work as well as messaging. With it, Claude can set up integrations between Customer.io and a user's data warehouse, CRM, and other tools. Claude can also add the SDKs to the user's apps. Both tasks appear in the connector's Claude marketplace listing among the things Claude can do today.